Which string should you search for to find Ruby code still written for the beta of the Claude Files API? Look for the beta header of that period, `files-api-2025-04-14`. Code that sends it can be moved to the current form: run version 1.64.0 or later of the Anthropic Ruby SDK, drop the header, and make the file calls through `client.files`, since the Files API is no longer in beta.